The Telemetry & updates page, listed under Desktop 3P in Organization settings, is where audit logs are exported by an Enterprise organization that runs Claude Desktop on a third-party provider (3P) and manages it from the Enterprise Admin Console. On that page, the "Export logs" button appears under Compliance. Such an organization doesn't have the Data and Privacy page that is otherwise used for this export. The file exported this way leaves out some administrator changes.